**I've never seen what an agent definition looks like as a request. Is there a way to get one without composing it from scratch?**

Yes, let the Claude Console produce it. While you configure a Claude Managed Agents agent in the Console's agent builder (in beta on every model), the Console shows the API request that is equivalent to your configuration. You fill in the model, system prompt, MCP servers, tools and skills visually, and the matching request is displayed as you work. Once you are satisfied with the setup, copy that request into your code. There is no need to translate the form fields into a request by hand.